**Should a thread stream get its own reconciliation logic?**

*Code review question. A colleague wrote a second reconciler for subagent streams in Claude Managed Agents and feeds every connection into one global accumulator. Is either choice necessary?*

The second reconciler is unnecessary, and the shared accumulator should be split. In Claude Managed Agents (beta), the accumulate-and-reconcile pattern applies as written to a session thread stream. That pattern collects `event_delta` text fragments into a temporary preview keyed by `(event_id, index)`, then discards the preview when the complete, buffered `agent.message` with the same `id` arrives. Delete the duplicate and call the session-level code.

What changes is the number of instances: run one accumulator for each stream connection. A client reading the session-level stream and one subagent's thread stream runs the same code twice, each copy with its own accumulator.